**Rendering footnotes from a cited answer**

*I want to show little footnote markers after each claim, naming the file it came from. What does a Claude API response with citations give me to work with?*

The answer may arrive as several text blocks. Each block can hold a claim Claude makes together with a list of citations supporting it, so loop over all the blocks and place markers after those that carry citations.

To name the file, use the citation's document index. It is 0-indexed over the list of all documents in your original request, across all messages. If you sent a contract, then an invoice, then a memo, index 0 is the contract and index 1 is the invoice. Keep your file names in that same order for the lookup.